Inference hooks, available on Claude Enterprise plans, sends every prompt to a server that the organization hosts, where it is checked against policy and allowed or denied before Claude responds. Three common uses are data loss prevention, real-time transcript archival, and enforcement of the organization's own policies. One setup serves these purposes across Claude, Claude Code, Cowork, and more.